A calculated property in a Timebase Atlas domain or library depends on a function that consists of a typed signature and a C# body. The function is wired to the property through a Calculated strategy set in an instance map, the `.map.json` definition used to populate a domain, and a compile step follows. The Claude marketplace listing for the Timebase Atlas plugin gives these steps to calculate-properties.